**Q: I found a skill called eval-audit-and-sweep in one of Anthropic's GitHub repos. It's an actively maintained tool I can send pull requests to, right?**

No. The eval-audit-and-sweep skill is an example exercise written for the "Picking the Right Model" workshop at the Code with Claude conference. It lives in the `rightmodel` folder of Anthropic's GitHub repository anthropics/cwc-workshops, at `.claude/skills/eval-audit-and-sweep/SKILL.md`. The folder's README describes the contents as "Workshop materials. Not maintained and not accepting contributions." The workshop's goal is to show how Claude Code can use a skill to audit an existing LLM evaluation suite and then sweep it across models and inference parameters.